**My vendors send invoices in all forms, some as PDFs and some as photos. Am I right that the Melio plugin for Claude can turn either kind into a bill?**

That's right. The Melio plugin for Claude accepts vendor invoices uploaded as PDFs or as images and uses them to create bills in your Melio account. Uploading a file is not the only route, either. You can add bills and vendors directly in the conversation with Claude, and you can update existing bills and vendors the same way. The plugin's tool list includes `melio_bills_upload`, `melio_bills_manage`, and `melio_vendors_manage`.